`MessageCreateParams::new("claude-opus-5-6", [question], 16000)` wraps a user message into request parameters in the Anthropic Rust SDK. In the Files API example, `question` holds a reference to an uploaded document together with the text asked about it. The parameters go to `client.messages().create`, and `.text()` on the awaited response gives the answer that `println!` displays.

```rust
let question = MessageParam::user([
    DocumentBlockParam::from_file_id(&file.id).into(),
    ContentBlockParam::text("Summarize this report."),
]);
let params = MessageCreateParams::new("claude-opus-5-6", [question], 16000);
println!("{}", client.messages().create(params).await?.text());
```